**Does a Claude Platform MCP tunnel dial a fresh connection for each MCP request, and do responses come back by a different route?**

No on both counts. MCP tunnels, in research preview on Claude Platform, work in this order:

1. cloudflared, the connector in your network, opens an outbound connection on port 7844 to the tunnel edge (Cloudflare's edge servers). That connection stays open.
2. Anthropic's back end sends an MCP request to the edge over outer mTLS. The edge carries it across the existing connection to cloudflared, which passes it to the proxy at `localhost:8080`.
3. The proxy, Anthropic's routing component, uses the hostname to route the request to the upstream MCP server in your private network.

The response follows the same path in reverse, back to Anthropic's back end.